On Google Kubernetes Engine (GKE), Claude API access through Workload Identity Federation (WIF) can be tied to where a token comes from as well as to the service account it names. When the identity token is requested with `format=full`, the Anthropic federation rule can compare the Google Cloud project ID in its claims against a fixed value, which limits the rule to that one project's nodes. For a project called `my-project`, the comparison reads:

```text
claims.google.compute_engine.project_id == "my-project"
```

This expression is added to the federation rule as a `condition`.